**The "intake" in Clinical Trial Forecast prompts**

"Intake" is a word that prompts of the Clinical Trial Forecast skill use for a particular input. In a run of this skill, which lives in the anthropics/life-sciences repository and estimates the probability that a registered clinical trial meets its goal, the intake is the file `intake/notes/background.md`. The mapping has a condition: it holds when the person requesting the forecast supplied background. The path is relative to the run's project folder.